**Local testing procedure for plugin MCP integration**

Local testing of a Model Context Protocol (MCP) server in a Claude Code plugin takes five steps in the plugin-dev plugin's mcp-integration skill:

1. Configure the MCP server in `.mcp.json`.
2. Install the plugin locally (`.claude-plugin/`).
3. Run `/mcp` to verify that the server appears.
4. Test tool calls in commands.
5. Check the `claude --debug` logs for connection issues.